`morning-plant-pulse`, a Claude for Manufacturing skill, restricts how Claude reports the dashboard publish. Claude says "updated" only when the publish returned a URL in that same run. If it cannot publish, Claude saves the page to `pulse-output/` and says "the dashboard was not updated." The reply is a summary of about 150 words that names the page, and the full page goes into the reply only if nothing could be written.